A developer looking for the official tutorial on Zoom chatbots can use the repository `zoom/chatbot-nodejs-quickstart`, and one who wants to see AI integration through a Claude chatbot can turn to `zoom/zoom-chatbot-claude-sample`. Both repositories live under Zoom's organization on GitHub. They appear in the sample code list of the `build-zoom-team-chat-app` skill, the Zoom Team Chat reference that ships in the Zoom plugin for Claude.